Risk detection settings for self-hosted Claude Managed Agents control the feature that flags risky agent sessions, and they belong in the server's settings file. Each dot in a key marks one level of nesting, so `risk_detection.serve` is the key `serve` inside a `risk_detection` section. If that section already exists, add the key to it. Docker Compose and Kubernetes deployments set these values in the file, not as environment variables, and Kubernetes places them under `config` in the existing `server` block. Apply the change after each edit.